**I assumed Claude's Linear connector only handles tickets. Is that all it covers?**

No, its reach is wider than issues. The Linear connector's entry in the Claude marketplace lists 22 tools. Issues take up a good share of them, along with issue statuses and issue labels, but the list also covers comments, cycles, documents, projects, teams and users, and it includes a tool for searching documentation. A few names show the spread: `create_comment` for comments, `list_cycles` for cycles, `get_document` for documents, `update_project` for projects, `get_team` for teams, `list_users` for users, and `search_documentation` for documentation search.